**Does it take Claude Mythos Preview to find serious bugs with AI, or did Anthropic say weaker public models could do it too?**

According to Anthropic, less capable models could already do it. Its post "Preparing your security program for AI-accelerated offense" stated that publicly available models below the level of Claude Mythos Preview were already able to find serious vulnerabilities that traditional reviews had missed for long periods. Anthropic added that the effect runs in both directions. Attackers can use AI to move faster, and defenders who adopt AI tools to secure themselves can move faster as well. The post's recommendations are addressed to those defenders.